**Vaults and MCP authentication**

A vault is where Claude Managed Agents keeps the credentials that a Model Context Protocol (MCP) server requires for authentication. MCP servers give agents tools for working in other systems. For one that uses OAuth, the tokens go in an `mcp_oauth` vault credential. A self-hosted Claude Managed Agents server refuses that credential unless it has an encryption key or a secret manager. The Kubernetes and Docker Compose installs set the encryption key.